**Empty `platformSettings` results in the TRES MCP GraphQL API**

The `platformSettings` query reads the stored settings of blockchain and exchange platforms in TRES Finance, and it can come back with no results. The tres-settings-management skill, part of the TRES Finance plugin for Claude Code, describes that outcome as normal: the platform has no custom overrides and uses defaults. The skill tells Claude to explain to the user that defaults apply.